**What output styles change in Claude Code's system prompt**

Output styles, the markdown-defined writing styles available to Claude Agent SDK agents, modify the system prompt that Claude Code has underneath. The modification leaves out the portions of that prompt that focus on software engineering. As a result, a developer gains more control over the agent for a specific use case beyond software engineering work. The Claude Cookbook's chief of staff agent, which advises a startup CEO on growth and financial sustainability, is an example of such a use case.